`us-docker.pkg.dev/anthropic-public-registry` holds the published artifacts of the MCP tunnel for Claude Enterprise. The Helm chart is under `charts/`, and the two container images are under `images/`. Each reference ends with `@` and a digest, shown here as a placeholder for the value from the MCP tunnel releases page:

```
us-docker.pkg.dev/anthropic-public-registry/charts/tunnel@<chart-digest>
us-docker.pkg.dev/anthropic-public-registry/images/tunnel-gateway@<gateway-digest>
us-docker.pkg.dev/anthropic-public-registry/images/tunnel-client@<client-digest>
```